**What can Claude touch on a shared build server?**

Priya administers Linux build servers, and her engineers want Claude working on code there without copying it to their laptops. Before she approves, she asks which account will do the work on the server.

The feature is SSH remote sessions in Claude Desktop on third-party (3P), version 1.40609.0 or later. An SSH remote session is a Code session whose interface stays on the user's device while the Claude Code engine runs on a host reached over SSH. On a Linux or macOS host, the engine runs as the SSH user, and so does the remote server that Claude Desktop places there to start it.

Priya should therefore review each SSH user's rights on the host, `sudo` rules included. She then lists only hosts she trusts in `sshHostAllowlist`, because sessions are off until hosts are allowed.